`projectsEnabled` is a boolean managed-configuration key in Claude Desktop on 3P, labeled "Allow projects" and available since version 4.4212.0. It lets users group chats and tasks into projects. Turning it off hides projects without deleting them, and they come back when the key is turned on again. In the meantime, their tasks and chats are listed ungrouped, and the app's Free up space option deletes old ones along with the files that Claude saved in them.